**Prompt restarts and no metered-network wait in Claude Desktop**

On a Low Data or metered network, a Claude Desktop automatic update normally waits for up to 12 hours. Likewise, the forced restart for an update left uninstalled normally looks for a pause in user activity. One setting removes both waits: updates skip the network delay, and the restart happens the moment the enforcement window closes, even if the person is active. A running Claude task or a silent update server still postpones it. Administrators of third-party (3P) deployments get this behavior by setting `autoUpdaterEnforcementHours`.